**My teammate says a thinking budget can be bigger than `max_tokens`. Wrong, surely?**

*I learned that with Claude's extended thinking the budget always has to fit under `max_tokens`. She insists her agent runs with a larger one.*

You're each describing a different case. The Claude API applies one of two upper limits to `thinking.budget_tokens`, depending on interleaving, which is Claude thinking after tool results rather than only at the start of the turn:

- **Interleaving not in effect:** the budget must be below `max_tokens`.
- **With the `interleaved-thinking-2025-05-14` beta:** the budget must be no larger than the model's context window size.

Exceeding either limit returns a 400 `invalid_request_error`. The beta works only on certain models, and Claude Opus 4.6 ignores it, so check that interleaving is actually in effect before relying on the context window limit.